**How to move domain lists from the Messages API to Managed Agents**

A Claude integration that already filters `web_search` or `web_fetch` in the Messages API can reuse its field names in Managed Agents, where web domain restrictions are in Beta. `allowed_domains` still lists the only reachable hosts, and `blocked_domains` still lists the forbidden ones. The entries themselves face stricter rules, so review each list before copying it.

1. **Find the current lists.** In the Messages API they sit on the `web_search` or `web_fetch` tool in each request.
2. **Choose the new location.** In Managed Agents they belong on the `web_search` and `web_fetch` entries of the agent toolset. Each tool carries its own list, so the two can differ.
3. **Count the entries.** A Managed Agents list may hold 64 domains at most. Trim any list that runs longer.
4. **Look for non-ASCII characters.** Managed Agents accepts only ASCII domains. The Messages API tolerates Unicode entries while recommending against them, so an older list may contain some.
5. **Remove paths from `web_fetch` entries.** Managed Agents does not permit a path in a domain listed for `web_fetch`, in either the allowed or the blocked list. An entry such as `example.com/docs` is invalid there.

Step 5 needs judgment. Cutting `example.com/docs` down to `example.com` satisfies the format rule, but the entry now names the host instead of one path on it. Decide whether allowing or blocking that host matches the intent before saving the change.